**A starter kit for students on unknown platforms**

A coding school is writing a starter project in which Claude looks up exercises on the school's remote tool server. Students will run it on whichever account their employer provides, and the author wants one version string that nobody has to edit.

The project uses the MCP connector, which lets the Messages API reach remote Model Context Protocol (MCP) servers without a separate MCP client. The feature is in beta, so each such request needs a beta header. Two values are accepted on every platform that offers it:

- `mcp-client-2026-11-21`
- `mcp-client-2025-11-20`

Both work on the Claude API, Claude Platform on AWS, Claude Models on Google Cloud (Anthropic managed), and Microsoft Foundry. The author can ship either as the default. A third value, `mcp-client-2026-09-15`, is a poor default because only the Claude API and the Google Cloud offering list it.